If an application needs to offer workflows that people start whenever they want them, the timing has to rest with the user rather than with Claude or the app's code. Of the three core primitives on a Model Context Protocol (MCP) server (tools, resources and prompts), the ideal one for this on-demand requirement is the prompt, a predefined workflow under user control.